**Someone just told me "Video SDK isn't working" and nothing else. Does the Zoom plugin for Claude have anything for that situation?**

Yes. The Zoom plugin, a partner-built Claude plugin in the anthropics/knowledge-work-plugins GitHub repository, includes a reference written for exactly that kind of vague report. It is titled "Video SDK Triage Intake (What to Ask First)" and belongs to the plugin's video-sdk skill, at `partner-built/zoom-plugin/skills/video-sdk/references/triage-intake.md`. The reference is meant for cases where a person says "Video SDK isn't working" without enough context, and it lists the questions to ask first about their Zoom Video SDK setup.